**Q: For `COMPOSE_FILE`, do I list only the add-on files and let Compose pick up the base one? Rolling back self-hosted Claude Managed Agents, and our stack has more than one Compose file.**

List every file. When the stack uses extra Compose files, `COMPOSE_FILE` has to include the base `docker-compose.yml` and any `docker-compose.override.yml` alongside the extras. For a stack with the base file plus an egress file, the export looks like this:

```bash
export COMPOSE_FILE=docker-compose.yml:docker-compose.egress.yml
```

If you also have a `docker-compose.override.yml`, add it to that list. Set the variable in the terminal where you run Compose commands, before you redeploy the old release and before you later reapply the idle cleanup limit.